A developer at a print-on-demand shop wrote a scheduled job that fetches security sign-off records with one request and exits. A reviewer asks what happens when the results do not fit in a single response.

The Compliance API Activity Feed is paginated, so a read of Security posture activities needs a loop:

```text
query = activity_types[]=org_security_control_attestation_updated
      & created_at.gte={now - 4 hours}
      & order=asc
      & limit=5000
cursor = null
loop:
  if cursor is null:
    page = GET /v1/compliance/activities?{query}
  else:
    page = GET /v1/compliance/activities?{query}&after_id={cursor}
  for activity in page.data:
    if activity.id is not in stored_ids:
      store(activity)
      add activity.id to stored_ids
  if not page.has_more: break
  cursor = page.last_id
```

Each activity with an unseen `id` is stored. A false `has_more` ends the run. Otherwise the page's `last_id` goes out as `after_id`, and under `order=asc` that fetches the following page of newer activities. The cursor starts as null on every run.